**Q: In the Anthropic Rust SDK, how do I look up models through the beta client, and what do I get back?**

Use `client.beta().models()`, which has two methods. To fetch one model by its ID, call `retrieve(ModelRetrieveParams)`. It sends `GET /v1/models/{model_id}`, and awaiting it returns a `BetaModelInfo`. To see the list of models, call `list(ModelListParams)`, which sends `GET /v1/models` and returns a `Page<BetaModelInfo>`, a page of model records.

```text
retrieve(ModelRetrieveParams)  GET /v1/models/{model_id}  -> BetaModelInfo
list(ModelListParams)          GET /v1/models             -> Page<BetaModelInfo>
```

Both belong to the beta part of the client, so the record type is `BetaModelInfo`. The non-beta `client.models()` returns `ModelInfo` and `Page<ModelInfo>` from the same two paths.